**Troubleshooting: building analysis from folders and browser charts in Claude Cowork**

**I'm unsure what has to be in place for Claude to reach my files and a website.**
For a Claude Cowork task started from the Claude Desktop app, local files and websites take different routes. Claude reads your local files through the app while it is open, so keep the app open as the task runs. It connects to websites through Claude in Chrome, the browser connector.

**The chart I need has no easy export.**
Point Claude at the chart in your browser. With Claude in Chrome, it extracts the underlying numbers and is not limited to the values that happen to be labeled. This works on dashboards, reports and data tools that don't offer easy exports.

**Claude started working before I could look at its approach.**
A review step is something you request. In your prompt, ask Claude to share its plan and wait for your OK, for example by ending with "Show me your plan and wait for my OK before you start."

**I want to be sure the numbers are right before the board sees them.**
Run a spot check before the chart goes into your deck. For a chart built from board decks and from FRED, a site of economic data, the check has two parts. First, open one of the original board decks and confirm that the revenue figures Claude extracted match what is on the slide. Second, compare the FRED values with the quarters you asked for and make sure they line up. A short check at this point spares you a correction during the meeting.